**Two directions for AI in humanitarian work: inward and outward**

Nayid Orozco, AI Solutions and Delivery Manager at the humanitarian organization Prosper Global, drew a contrast in a Q&A with Anthropic about the organization's Claude deployment. One direction keeps AI within the organization that adopts it. The other extends it to local actors.

| | Inward | Outward |
|---|---|---|
| Who uses AI | The organization itself | The organization and also its partners |
| Where the benefits go | They stay inside large organizations | They are pushed to local actors |
| Who takes this focus, according to Orozco | Much of the sector | Prosper Global |

Prosper Global favors the outward direction. Orozco said that the bigger prize lies in raising the performance of local and hyper-local actors, since that is where impact is actually made. The organization already works with a wide range of mostly local partners, and it sees real opportunity in helping them get access to AI and use it. This adds to Prosper Global's own use of AI and does not replace it.

Orozco pointed to the Impact Alliance as a place where some of this is already taking shape. The alliance joins Prosper Global with Save the Children and CARE. Orozco described it as a collaborative effort across three leading non-governmental organizations (NGOs) to work in a way that is more connected, efficient, and locally led.

Orozco stated the preference directly: "The way we most want to influence where AI goes in humanitarian work is pushing the benefits outward to local actors, rather than keeping them inside large organizations."